Marisol runs a small catering business from her Android phone. She asks Claude for wording, copies it into a text, switches to her calendar to type in the booking, and then opens the clock for a prep timer. She wants fewer hops between apps.

Claude on Android can connect with the phone's system apps, so she can take action directly from the conversation without copy-paste. In a chat, Claude can draft messages and emails, create calendar events, set alarms and timers, and find locations through her everyday apps. She asks in plain words, such as "Start a 20-minute timer for the rice" or "Draft a message to my client confirming Saturday's menu."

Using Claude with Android apps is supported on all Claude plans. The location tool is an exception, since members of Team or Enterprise plans can't access it at this time.